**Extra pages beside `report.html`**

An extra page is how the claude-api skill's `/claude-api hillclimb` workflow delivers a view that the generated report lacks. With the lite report from `build-report-lite.mjs`, that could be a chart, a round's diff shown on the page, or a dashboard. The page sits beside `report.html` and never replaces it, following the skill's report schema rules for pages beyond `report.html`. It is built when the user asks for it and is not offered unprompted.